**From a local repository to the whole GitHub platform**

Real-world agents often have to reach systems beyond their own filesystem and web search, such as databases, APIs and specialized services. The Claude Cookbook's Observability Agent notebook of September 12, 2025 widens an agent's reach in two stages: first local Git work through the Git MCP server, then full integration with GitHub through the GitHub MCP server. The standard behind both connections is the Model Context Protocol (MCP). The agent itself is written with the Python package `claude_agent_sdk`, which the notebook refers to as the Claude Code SDK.